**What versioning scheme does the Anthropic Rust SDK use? I'd like to know whether I can take minor updates without worrying.**

The `anthropic` crate follows semantic versioning, or SemVer, as Cargo defines it. SemVer is a convention in which the version number signals whether a release is compatible with earlier ones. Cargo's definition is at https://doc.rust-lang.org/cargo/reference/semver.html, and that is the one to read when judging an update to this SDK.

As for minor updates, be careful for now. The Rust SDK is in beta, and until version 1.0 a minor release can include breaking changes. Check that your code still compiles and passes its tests after moving to a new minor version.